The narration script for a tutorial video about a cloud-forensics timeline tool ends with a blank: what does the customer see after accepting Anthropic's invitation, and what should they do next?

The invitation is a Claude Platform enrollment link, which connects the customer's user profile to their Anthropic organization in the Verification Portal. Success brings a confirmation titled **Profile linked**, with two buttons, **View programs** and **View linked accounts**. The customer stays in the portal, where they can see the programs available to their organization and apply for them.

The narrator should avoid promising a redirect, since the portal doesn't send the customer back to the tool and Anthropic doesn't notify the tool of the link. Linking approves nothing by itself either. A fitting last line tells viewers to look at the programs, apply if needed, and return to the tool when finished.